`client.Beta.Organization.Users` is the capitalized accessor path that the C# and Go SDKs share for the members resource of the Claude Admin API. After that path the two languages differ.

| | C# | Go |
| --- | --- | --- |
| Call | `.List(new() { Limit = 10 })` | `.ListAutoPaging(ctx, params)` |
| Auto-paging | `await foreach (var u in page.Paginate())` | `.Next()` and `.Current()` |

In the C# loop, `page` stands for the page obtained from `List`.